A graduate student with no software budget hears that Claude can be connected to hundreds of scientific tools through ToolUniverse. Before installing anything, he wants to know whether some ToolUniverse features sit behind a paid tier, and his advisor asks whether they can read the code.

Both answers are favorable. ToolUniverse is open source under the Apache License 2.0, and that license allows free access to every feature in ToolUniverse. The source code is published on GitHub, so the advisor can read it there. To use ToolUniverse with Claude, the student installs it as a desktop extension in the Claude Desktop App. The third-party databases and services that ToolUniverse connects to are a separate matter: copyright and intellectual property rights in their data and content stay with the original owners.